JSON outputs and strict tool use are the two structured outputs features that take over from forced tool calls on Claude Fable 5.2 when the goal is schema-valid JSON. Strict tool use means setting `strict: true` while keeping this tool choice:

```json
{"tool_choice": {"type": "auto"}}
```

There is one exception. In an organization with customer-managed encryption keys, structured outputs aren't available for Claude Fable 5.2 or Claude Mythos 5.2, so neither option applies. Code in such an organization leaves out `strict` and validates the tool input itself.